Turning a described game idea into something playable within minutes is the promise made by one plugin in the Claude marketplace on claude.com. The user explains the idea to Claude, and the listing says what comes back is "a finished browser game with levels, sound and a real ending." The plugin that makes this claim is called Video Game Studio.